Dollars and answer quality are separate questions when speeding up a Claude API workload. Take a team that turns on caching and finds that its spending has not gone up. The team has learned something about money, but it still has no evidence that the model's output is unchanged, because workloads differ and only the project's eval can show that quality held. What the team can say at this stage is that the change "adds no cost", a claim limited to dollars.